**We don't stream. When `linked_organization_billing_unavailable` comes back, what do we tell the customer?**

Give them both fixes, because a non-streamed Claude API request gets HTTP `402` whichever moment the error occurred. In linked billing (Claude Platform OAuth, beta), the timing changes the meaning. Before a reply starts, the code means Anthropic can't bill the customer's organization, with suspension as one example, and the response gives no reason. The customer should check their Claude account and billing status with Anthropic. After a reply has started, the usual cause is that credit ran out, though a suspension can cut a reply too. The customer should then buy credits on their Billing page or check their account. Having no credit when the request arrives produces `linked_organization_spend_limit_reached` instead.